The Post-Build Event in the Zoom plugin's Windows Meeting SDK skill is a Visual Studio step that copies the Zoom Meeting SDK's DLLs from the SDK's `bin` folder for the current platform target into the build's output directory:

```cmd
xcopy /Y /D "$(SolutionDir)SDK\$(PlatformTarget)\bin\*.*" "$(OutDir)"
```

To build and run, the skill has the developer open the solution in Visual Studio, select the x64 or x86 configuration, and press F5. The plugin is partner-built and published in Anthropic's knowledge-work-plugins repository.